**Can I get the claude-api skill from source with one command?**

*I'd like to read the skill before trusting it, then add it to an environment that isn't Claude Code.*

Both are possible, because the skill is open source. The `claude-api` Agent Skill, which equips Claude with reference material for the Messages API and Claude Managed Agents (beta), lives in the Anthropic skills repository at github.com/anthropics/skills. You can read it there and install it in any environment that supports Agent Skills. The install uses `npx`:

```bash
npx skills add https://github.com/anthropics/skills --skill claude-api
```

Claude Code users can skip this step, since the skill is already bundled there.